**Our security team and our platform team both need to set Claude Code policy, and we keep colliding in one `managed-settings.json`. Can we split it up?**

Yes. Claude Code 2.1.83 (March 25, 2026) added a drop-in directory named `managed-settings.d/` that sits alongside `managed-settings.json`, the file that holds organization policy. It let separate teams deploy independent policy fragments, so your security group and your platform group can each ship their own fragment rather than editing the same file.

The fragments merge alphabetically, so the names you give them determine the order in which Claude Code combines them. Run `claude --version` to confirm that the machines you manage are on 2.1.83 or later.